Code that marks advice as received as soon as the `anthropic.advisor` thread stops has a bug in Claude Managed Agents (beta). Normally the advisor thread is created (`session.thread_created`), runs (`session.thread_status_running`), delivers its guidance, goes idle with `stop_reason: end_turn` (`session.thread_status_idle`) and terminates (`session.thread_status_terminated`). Delivery is not promised to come before those last two events, however. The event that actually carries the advice to the primary thread is `agent.thread_message_received`.